Not every entity needs every onboarding step in TRES Finance. Without EVM wallets, Step 3 (balance validation) can be dropped. With no present need for contacts, Steps 6-7 (exporting unidentified addresses and importing contacts) can go, and lacking high-volume wallets, so can Step 8 (rollup rules). The decision is the user's: "Always respect the user's choice and move to the next step" is the instruction Claude receives from `tres-onboarding`, a skill in the TRES Finance plugin for Claude Code.